The first test worked: Claude returned a cheerful description of a pottery class for a craft studio's booking site. Seconds later the developer opens the Claude Console to see the call counted, finds nothing there, and starts to suspect that it went to the wrong organization.

An empty Usage page right after a first API call on Claude Platform on AWS is expected. Usage data can take a few minutes to appear in the Claude Console, so the fix is to wait and look again, with no configuration change. To confirm which organization she is viewing, she can check the bottom-left of the Claude Console sidebar. When she is signed in through the AWS Console, the Claude Console scopes to her Claude Platform on AWS organization and shows an **Account managed by AWS** indicator there.